The Notion Memory plugin in the Claude marketplace contains five skills. One is notion-memory, which shares the plugin's name. The other four are bundled in and are described by the plugin's listing as "the 4 official Anthropic Notion skills": knowledge-capture, meeting-intelligence, research-documentation and spec-to-implementation. In the list of what is included, each of these carries a prefix, as in notion-knowledge-capture and notion-spec-to-implementation.